**Q: Binder Gauntlet: which backbone generators, how many, and what does sequence design?**

At least two backbone generators are required by Anthropic's Binder Gauntlet guide for the `binder-gauntlet` skill. You choose them from this list:

- RFdiffusion or a successor (RFdiffusion3, RFD4-Proteina)
- BindCraft
- PXDesign
- BoltzGen
- Proteina-Complexa
- the ESM cookbook's gradient-guided binder design through ESMFold2
- another open de novo binder generator that your group trusts

The last entry means the named tools are not the only ones allowed, provided the alternative is open and your group trusts it. For sequence design, the guide calls for ProteinMPNN or SolubleMPNN (the LigandMPNN code base).